**When Claude needs to see Teams discussions too**

A project coordinator at an architecture studio can ask Claude about her email and OneDrive files, but most design decisions happen in Teams channels and recorded meetings. She asks the studio's administrator how Claude could read those as well.

Her studio uses a third-party (3P) deployment of Claude Desktop with the built-in Microsoft 365 connector, which arrived in v1.12603.1 (2026-06-11). That release had the connector request read-only access by default, for searching and reading mail, calendar, OneDrive and SharePoint. It also let administrators grant additional read scopes, meaning permissions to read more kinds of content, such as Teams channel messages and meeting transcripts.

The administrator makes the change by adding those read scopes in the scope setting of the connector's managed server entry. The extra scopes described in that release were for reading.